**`teardown.sh` in the claude-cookbooks Kubernetes example**

`teardown.sh` is the cleanup script for the Kubernetes hosting example for the Claude Agent SDK in Anthropic's claude-cookbooks repository. It does two things: it deletes the kind cluster used for the local end-to-end run, by way of `kind delete cluster`, and it removes the `certs/` directory. The script sits at the top level of the `kubernetes/` directory.

```bash
./teardown.sh        # kind delete cluster + remove certs/
```